The `principal` field of a `BetaAPIKey` object names the identity that a Claude API key acts as, which is either a User or a Service Account. It is `null` if the key is not bound to a principal. For a User, the field has `type` set to `"user_actor"` and a `user_id`:

```json
"principal": {
  "type": "user_actor",
  "user_id": "user_01WxYzAbCdEfGhJkMnPqRsTu"
}
```

The beta Disable API Key endpoint includes this field in its response.